New Claude Code usage data may arrive while an export job is still stepping through pages. With the Claude Code Analytics API, that does not cause skipped or repeated records, since one pagination session holds to the same data boundary throughout. Stable paging comes from a token that captures where the last record was located. That token is the cursor, which responses deliver in `next_page`.